Claude Approvals, the Claude Ship check that applies an approval policy to GitHub pull requests, is started by a policy file in the repository. Begin in observe mode, where the **Claude Approvals** check reports what your policy would decide and normally doesn't block a merge. Observe mode is billed. Claude Approvals is in public beta on Team and Enterprise plans and is the last of the three Claude Ship agents to set up, after Code Review and PR Steward.